A sports statistics bot fetches a long season table with a tool, and its developer marks the result for caching so that fans' follow-up questions can reuse it. On Claude Haiku 4.5 with thinking on, the first follow-up still misses the cache for that table. The request to the Claude API looks like this:

```text
User:      Who scored most this season?
Assistant: [thinking 1] [tool_use]
User:      [tool_result, cache breakpoint]
Assistant: [thinking 2] [text]
User:      [text, cache breakpoint]
```

A cache breakpoint covers the content before it, including `[thinking 1]`, the block with Claude's reasoning ahead of the tool call. Claude Haiku 4.5 keeps only the current turn's thinking by default, so the fan's text message strips both blocks. The miss begins at `[thinking 1]`, earlier than the breakpoint on the `tool_result`.

Keeping the blocks allows hits across turns. The developer can override the default with thinking block clearing or pick Claude Sonnet 5.5, which keeps all earlier thinking.